**Who Claude 101 is for**

Claude 101, a Claude Academy course, is aimed at anyone getting started with Claude at work. It serves two groups. New users get a guided path that runs from their first message to confident daily use. Existing users get a structured tour of six features: projects, artifacts, skills, Connectors, Enterprise Search, and Research. Trying Research hands-on takes a paid plan, and Enterprise Search takes a Team or Enterprise plan.